**I went looking for `.fileId()` on `ResourceAddParams.builder()` to attach an upload to my open Claude Managed Agents session. Am I on the wrong builder?**

You're one level too high. In the Anthropic Java SDK, `.fileId(...)` is set on `BetaManagedAgentsFileResourceParams`, and `ResourceAddParams` wraps that object through `.betaManagedAgentsFileResourceParams(...)`. Pass the wrapper, along with the session ID, to the beta `resources().add` call:

```java
var resource = client.beta().sessions().resources().add(session.id(), ResourceAddParams.builder()
    .betaManagedAgentsFileResourceParams(BetaManagedAgentsFileResourceParams.builder()
        .fileId(file.id())
        .build())
    .build());
System.out.println(resource.id()); // "sesrsc_01ABC..."
```

`file.id()` comes from your earlier `client.beta().files().upload(...)`. What you get back is a session resource with its own identifier, which looks like `"sesrsc_01ABC..."`. Keep that ID if you expect to detach the file later, because the delete call takes it.